Every flag raised by the payroll-prep skill in Anthropic's Small Business plugin has four parts. "Who" is the person's name, "when" is the specific date or shift, "what" gives both numbers where two exist, and "what it costs" is the dollar impact, when that can be computed honestly. The skill's anomaly rules hold that a flag carrying an invented dollar figure is worse than no flag at all. If the hours are unknown, the flag says that the cost is unknown too.